Some cautions in an agent's files may never have been written by a person, since the model might have added them itself. Ahead of a switch to Claude Fable 5.2, ask of each one whether its reason still holds, and delete it if not. Give absolute rules a stated scope and reason. Restarting with trimmed memory and notes is an option to weigh for a system that has already stalled. This review covers the rules, notes, and memories that have built up in memory files, notes, and instruction files.